Reviewers at an auction house attach notes to Claude plugins, and the notes app files them under each plugin's name. One note has vanished and another appears on the wrong plugin.

Names are not stable keys in the Plugins API, which serves Claude Enterprise organizations. `name` is unique only within its marketplace, so two marketplaces can hold the same name. It is fixed for organization-owned plugins, but it changes when a member renames their own plugin in claude.ai. The notes belong under `id`, prefixed `plugin_`, which the Python SDK returns in the list:

```python
client = anthropic.Anthropic()

plugins = client.organization.plugins.list(owner_type="organization", limit=20)

for plugin in plugins:
    print(f"{plugin.id}: {plugin.name}")
```

Passing a value without the `plugin_` prefix as `plugin_id` returns `400`. A prefixed ID that is not in the organization's inventory returns `404`.